**Unapproved MCP connections in Claude: can anything find them and tell me who's responsible?**

Surf AI is aimed at that problem. It reads Claude usage from the Claude Compliance API and detects unsanctioned MCP connections, meaning MCP connections your organization hasn't approved. Each one is tied to an accountable owner, and Surf AI then drives remediation.

The Compliance API is the interface that security and compliance platforms use to monitor Claude activity, and it is available to Claude Enterprise plans and Claude Platform customers. In a Claude Enterprise organization, only the Primary Owner can enable it, from Organization settings > API.